**Reference: tools in the Fibery plugin for Claude**

The Fibery plugin connects Claude to a workspace in Fibery, a modular work platform. Its Claude marketplace listing names the tools below, grouped here by what their names suggest.

*Building structure and content.* `create_databases`, `create_entities`, `create_automation`, `create_report`, `create_custom_app` and `create_custom_app_dev_token`.

*Creating fields.* `create_primitive_fields`, `create_relation_fields`, `create_formula_field`, `create_multi_select_fields` and `create_files_fields`.

*Converting fields.* `convert_date_fields`, `convert_formula_field`, `convert_number_fields`, `convert_relation_fields` and `convert_select_fields`.

*Tabs.* `add_chart_tab`, `add_metric_tab` and `add_table_tab`.

*Comments.* `add_comment`, `add_inline_comments` and `add_suggestion_comments`.

*Files.* `add_file_from_url` and `attach_files`.

Some naming details are easy to get wrong. The formula tools are singular (`create_formula_field`, `convert_formula_field`), while the other field tools end in the plural `_fields`. Among the comment tools, `add_comment` is singular and the inline and suggestion variants are plural. The tab and comment tools all begin with `add_`, as does `add_file_from_url`, whereas the other file tool is `attach_files`.

Two of the tools carry "custom_app" in their names, and custom apps are a capability that the listing describes separately. When Fibery's views aren't enough, a user can ask Claude to build a custom app on their Fibery data. The listing's examples are a step-by-step intake form and a dashboard, and it states that the data remains in Fibery with permissions and history intact.